Before a Friday meeting, Tomás, who leads the moderators of a customer forum, needs to see what is waiting for review, who ranks at the top among members, and how the forum is organized. The last time he wanted this, he asked a colleague for a specially built data file and had to wait for it.

The Claude marketplace listing for Gainsight (Customer Communities) speaks to this delay. The plugin is the Gainsight Community MCP, which connects a Gainsight Customer Community to Claude. According to the listing, users can "review moderation queues, browse leaderboards, and audit community structure without waiting on a custom export."

Those three tasks line up with what Tomás needs: the moderation queue holds what awaits review, the leaderboard shows member rankings, and the structure audit covers the forum's organization. The listing's claim is that none of them requires a custom export first.